The Dash0 plugin for Claude Code captures four kinds of activity from a Claude Code session: tool calls, LLM invocations (calls to the large language model), token usage, and errors. It records these as OTel traces, where OTel is the short name for OpenTelemetry. Dash0 makes the plugin, which appears in the Claude plugin marketplace.